**A starting class for Zoom Video SDK callbacks on Windows**

A developer who needs a C++ class that receives Zoom Video SDK events on Windows can copy a ready-made skeleton and add an implementation to each method. The skeleton derives from the SDK's delegate interface and marks every callback `override`:

```cpp
class MyDelegate : public IZoomVideoSDKDelegate {
public:
    void onCameraListChanged() override {
        // Called when camera list changes
    }
    // ...
};
```

This template, together with the list of `IZoomVideoSDKDelegate` callbacks, lives in the anthropics/knowledge-work-plugins repository on GitHub, inside the partner-built Zoom plugin, at `partner-built/zoom-plugin/skills/video-sdk/windows/references/delegate-methods.md`.